A newly created Pinecone index needs time to initialize, and an index that already exists should not be created again. The Claude Cookbook's February 2024 Python notebook on retrieval-augmented generation with Claude and Pinecone covers both cases. It collects current names with `[index_info["name"] for index_info in pc.list_indexes()]` and creates the index only if its name is absent. After creation it waits in one-second sleeps until the `ready` status from `describe_index` is true, then opens the connection through `pc.Index` on the Pinecone client `pc`:

```python
while not pc.describe_index(index_name).status["ready"]:
    time.sleep(1)

index = pc.Index(index_name)
```